`jq -r '.secret // empty'` extracts the per-session secret from the work-item JSON that `ant beta:worker poll --on-work` sends to its spawned script on stdin. The step is needed on Claude Managed Agents self-hosted environments because that command does not set `ANTHROPIC_WORK_SECRET` for the script.

```bash
ANTHROPIC_WORK_SECRET="$(jq -r '.secret // empty')"
```

Pass the value into the sandbox serving that session and nowhere else, and never write it to a log.